**Can't I just put MONGO_URI in the sandbox and let the agent run pymongo itself? Writing custom tools feels like extra work.**

You can, provided the sandbox is self-hosted. The Claude Cookbook recipe "Fraud Review Agent with MongoDB Atlas and Claude Managed Agents" (published June 22, 2026) calls this Path B, in-sandbox pymongo. You run the sandbox on your own infrastructure, the MongoDB client lives inside it, `MONGO_URI` is an ordinary container environment variable, and the agent queries MongoDB straight from its bash tool.

Don't do it on a cloud sandbox, because the connection string would land in session history. For that case use a host-side custom tool (Path A), where your own process runs the pymongo query and keeps the secret. Claude Managed Agents is driven through the Anthropic SDK's beta surface (`client.beta.*` in Python).